**Request path on Claude Models on Google Cloud (Anthropic managed)**

Claude Models on Google Cloud (Anthropic managed) sends API requests along a two-step path. Your request goes first to Google Cloud's gateway at `claude.googleapis.com`, and the gateway forwards it to Anthropic. Since your network connects to Google Cloud's endpoint, Anthropic's inbound IP addresses (`160.79.104.0/23`, `153.61.224.0/22` and `2607:6bc0::/48`) don't apply to API requests on this platform.